**Choosing Amazon Bedrock at the Claude Code login prompt**

Setting up Claude Code on Amazon Bedrock splits into two halves. The AWS half, which includes submitting the use case form that enables Anthropic models, is done a single time for each account. For the Claude Code half, run `claude` and wait for the login prompt. Amazon Bedrock is listed one level down: pick **3rd-party platform** first and **Amazon Bedrock** second. That selection starts the login wizard, which takes care of configuring Claude Code.